An IT administrator at a university lab pushes a folder containing the team's Claude Code add-on to every workstation. She wants it switched on for everyone and running before anything else.

The add-on is a mod, a plugin that runs code inside Claude Code, and the folder is a directory marketplace. This `managed-settings.json` deploys it:

```json
{
  "extraKnownMarketplaces": {
    "acme-tools": {
      "source": { "source": "directory", "path": "/opt/acme/claude-plugins" }
    }
  },
  "enabledPlugins": { "acme-guard@acme-tools": true },
  "prependPlugins": ["acme-guard@acme-tools", "sec-default@builtin"]
}
```

`path` is the absolute path of the directory containing `.claude-plugin/marketplace.json`, which must list the plugin by a relative path. `enabledPlugins` turns the mod on for every user who receives these settings. Claude Code follows the order in `prependPlugins`, so `acme-guard` runs first and the built-in guard second, both ahead of users' mods. Only an administrator should be able to write to the directory and every directory above it, because anyone who can write there can rewrite the mod.